`Replaced files` is how the name of a subfolder begins that Claude Desktop uses when you change the Cowork storage folder in Settings. If the folder you choose already contains a different file with the same name as one being copied, the existing file is moved into that subfolder. Look through it for edits worth keeping before you delete it. Versions released before December 17, 2026 may overwrite the file instead, so pick an empty folder with those versions.